**Code review: a Python chat loop that ignores Claude's stop reason**

The submitted code streams a reply from the Claude Messages API with the Anthropic Python SDK:

```python
with client.messages.stream(
    model="claude-opus-5-6",
    max_tokens=1024,
    messages=messages,
) as stream:
    for text in stream.text_stream:
        print(text, end="", flush=True)
    response = stream.get_final_message()

messages.append({"role": "assistant", "content": response.content})
```

**Comment 1: the append is unconditional.** A safety classifier can stop a response mid-stream, which is called a streaming refusal. This code would store the cut-off reply as though it were complete and keep the declined turn, which leads to more refusals from `claude-opus-5-6` on later requests. Please replace the last line with a branch:

```python
if response.stop_reason == "refusal":
    messages.pop()
    print("\n[This response was stopped. Try rephrasing your message.]")
else:
    messages.append({"role": "assistant", "content": response.content})
```

**Comment 2: keep the check after the stream.** The stop reason is sent only at the end, so test it on the final message.

**Comment 3: the planned Managed Agents port needs a different test.** In Claude Managed Agents, which is in beta on the Claude API and Claude Platform on AWS, a refused turn closes with a `session.status_idle` event as the session becomes idle. Look at both `stop_details.type` and `stop_reason.type` on that event, and handle the turn as refused if either one is `"refusal"`.